A language tutoring app in Rust asks Claude a question, shows the answer, and then needs the student's follow-up to build on it. The developer has been copying the reply text into a hand-made history list.

The Claude API Rust SDK (the `anthropic` crate, in beta) lets the reply go straight back into the request with `add_message`. Given `params`, the `MessageCreateParams` that was sent, and `message`, the reply, the app appends the reply and then the next user turn:

```rust
let message = client.messages().create(&params).await?;
let params = params
    .add_message(message)
    .add_message(MessageParam::user("Can you give another example?"));
let next = client.messages().create(&params).await?;
```

The app should check the reply first. A reply that is empty, refused or cut off in a tool call should not be added to the conversation.